**Q: I'm building a timeline of edits to Anthropic's Privacy Policy. When did the Development Partner Program first get added, and to which part?**

The date for your timeline is May 1, 2025. Effective that day, Anthropic added a reference to the Development Partner Program in Section 10 of its Privacy Policy, the section on Legal Bases of Processing. It was the only change Anthropic listed for May 1, 2025. In sequence, it followed the update effective February 19, 2025 and preceded the changes announced for September 28, 2025, whose effective date later moved to October 8, 2025.